A real-estate listings company already receives key alerts from Anthropic and wants bucket alerts at the same URL. The developer sends an update naming only the new alert types, and the key alerts vanish from the configuration. Later he tries to mute everything by sending `[]`, and nothing changes.

Both results follow from how updates work for organization webhook endpoints, a Claude API beta. The `enabled_events` field lists the event types an endpoint receives, and an update replaces that whole list. To add types, send old and new together to `POST /v1/organizations/webhooks/{webhook_endpoint_id}` with the `anthropic-beta: webhooks-2026-10-07` header:

```json
{
  "enabled_events": [
    "external_key.failed",
    "external_key.recovered",
    "external_storage.failed",
    "external_storage.recovered"
  ]
}
```

An empty list is the exception: it clears nothing, and the endpoint keeps its previous event types. Stopping deliveries takes `"state": "disabled"` or deleting the endpoint.